A university press's administrator keeps a spreadsheet of joiners, name changes and leavers, then updates Claude by hand each month. SCIM provisioning from Okta lets Okta handle this, and it is available on Enterprise plans and eligible Console organizations only. Team plans use JIT provisioning (at first login) instead.

On his Enterprise plan, he enables it in the Claude app in Okta:

1. Open the **Provisioning** tab and click "Configure API Integration."
2. Check **Enable API integration** and enter the SCIM Base URL and API Token from the WorkOS setup flow in Claude's Identity and access settings.
3. Click "Test API credentials," then save.
4. Under **To App**, enable **Create Users**, **Update User Attributes**, and **Deactivate Users**.

He also confirms that the email attribute maps to `user.email`, the same field the SAML assertion uses.